Tomasz keeps the books for a cycling club in a Google spreadsheet that took him years to arrange. He likes the idea of an assistant tidying it, but he worries that cells will change before he has looked at them.

The default behavior of the Claude for Google Workspace add-on addresses that worry. The add-on, which Anthropic announced in public beta on all paid plans on October 6, 2026, puts Claude in a sidebar beside a file in Google Docs, Sheets, or Slides, where it can make changes directly. Its default mode is called "Ask before edits". In this mode each change appears as an approval card, and Claude waits for the user's approval. Because it is the default, Tomasz starts in it. If he asks Claude to relabel a column, he sees a card for that change and decides whether to approve it.